An esports coaching startup analyzes match screenshots, some of them large, and keeps its infrastructure on AWS. Its prototype on the Claude API passes screenshots by link, and the founders want an AWS route that changes as little as possible about image handling.

Claude Platform on AWS is the match. Its vision availability equals the Claude API's: the Messages API and Claude Managed Agents, all models, and no noted restrictions on image source or size specific to that platform.

The two other AWS routes are tighter. Amazon Bedrock and Amazon Bedrock (bedrock-runtime) accept base64 sources only, so screenshots must be encoded and embedded in the request body. In the Messages API, both also cap each image at 5 MB (base64-encoded) and allow a lower total request size. Picking either would require the startup to replace its links with encoded images and check their encoded size.